**A key for a tool that cannot sign requests**

A wildlife sanctuary's volunteer-scheduling tool accepts only a pasted key, so its developer creates a Claude Platform on AWS API key. The IAM policy behind it allows `aws-external-anthropic:CreateInference` on the workspace, yet that grant alone is not enough.

Key-based callers need three more permissions. The first is `aws-external-anthropic:CallWithBearerToken`, an authentication-layer action that maps to no route and binds to no workspace ARN, so it goes on `"Resource": "*"`. The others are the AWS STS actions `sts:TagGetWebIdentityToken` and `sts:GetWebIdentityToken`, which every caller needs. These two statements add all three:

```json
[
  {
    "Effect": "Allow",
    "Action": ["aws-external-anthropic:CallWithBearerToken", "sts:TagGetWebIdentityToken"],
    "Resource": "*"
  },
  {
    "Effect": "Allow",
    "Action": "sts:GetWebIdentityToken",
    "Resource": "*",
    "Condition": {
      "ForAnyValue:StringEquals": {
        "sts:IdentityTokenAudience": [
          "https://api.anthropic.com",
          "https://platform.claude.com"
        ]
      },
      "StringEquals": {
        "aws:CalledViaLast": "aws-external-anthropic.amazonaws.com"
      }
    }
  }
]
```